**Checking completion: the Stop and SubagentStop hooks in Claude Code**

Claude Code runs hooks, which are user-configured actions, at fixed points in a session. The Stop hook fires at the moment Claude finishes responding and would normally wait for the user's next input. Its script can inspect what Claude produced and judge whether the task is really done. Returning JSON with `"continue": true` makes Claude keep working, which suits multi-step workflows. Common uses are holding Claude to a checklist until every item is finished, confirming that tests pass or that generated code compiles, and triggering a summary at the end of a session.

A hook does not have to be a shell command of `"type": "command"`. It can instead use `"type": "prompt"` with a `"prompt"` field. The claude.com article "Claude Code power user customization: How to configure hooks" (December 11, 2025) gives this Stop example:

```json
{
  "hooks": {
    "Stop": [
      {
        "hooks": [
          {
            "type": "prompt",
            "prompt": "Review whether the task is complete. If all requirements are met, respond with 'complete'. If work remains, respond with 'continue' and specify what still needs to be done."
          }
        ]
      }
    ]
  }
}
```

SubagentStop applies the same idea to subagents created via the Task tool. It fires whenever such a subagent finishes, rather than when the main agent does, and its configuration mirrors the Stop structure. It serves to validate subagent output against quality criteria, start follow-up actions based on the results, and log subagent activity for debugging or auditing.

The `continue` field belongs to a set of structured JSON fields that give hooks more control than exit codes do. The set also includes `decision` (approve, block, allow or deny), `reason` (an explanation shown to Claude) and `updatedInput` (modified tool parameters, applied before execution).